**Managing the legal workstream after closing**

"Outside counsel closes the deal. Legal inherits the mess." That inheritance consists of consents, contract assignments, entity rationalization, IP recordals and purchase agreement (PA) obligations. Program management for it means knowing which items are finished, which are coming due, which are blocked and which await a decision. It does not extend to HR org design, IT systems or integrating the business itself. The quotation and this self-described role belong to `integration-management`, a skill in the corporate-legal plugin of Anthropic's claude-for-legal repository.